Python's `set_messages_params()` updates the request parameters of the Claude SDK tool runner (beta) while leaving message history under the runner's control. After the call, the assistant message and tool result are still appended automatically. The example passes a lambda that copies the existing parameters and overrides `max_tokens`:

```python
for message in runner:
    runner.set_messages_params(lambda params: {**params, "max_tokens": 2048})
```